Arguments to a Model Context Protocol (MCP) tool are always a JSON object, never a bare string, number or array. The JSON Schema describing a tool's expected parameters therefore has to declare `type: "object"` at its root under the 2026-07-28 schema, even for a tool that simply adds two numbers. That JSON Schema is the `inputSchema` field of the `Tool` definition, typed as follows:

```ts
inputSchema: { $schema?: string; type: "object"; [key: string]: unknown };
```